# Troubleshooting: 400 Errors From `thinking.block_binding` on the Claude API

The beta object `thinking.block_binding` on the Messages API controls what happens when a replayed `thinking` block fails the preserved-thinking check, which compares the block's signature with the `system`, `tools` and messages sent before it. Several malformed requests return a 400 for reasons unrelated to the conversation history.

**The message ends in `block_binding: Extra inputs are not permitted`.** The request has the field but lacks the beta header. This is today's response to that combination, and it is no sign that the check ran. Add the header:

```http
anthropic-beta: thinking-binding-controls-2026-08-01
```

**Thinking is `"disabled"`.** Every model returns a 400 when `block_binding` accompanies that type. The header does not help, because the thinking type itself is the obstacle.

**The model is Claude Fable 5.2 and the type is `enabled`.** That type is a 400 on Claude Fable 5.2. Use `adaptive`, the type to pair with `block_binding` on any model that runs the check.

**The model is Claude Sonnet 5.5 and the type is `"between_tools"`.** This type rejects `block_binding`. For a measurement run, replay the request as `adaptive`.

A configuration that avoids these type problems looks like this:

```json
{"thinking": {"type": "adaptive", "block_binding": {"prefix_mismatch_behavior": "drop_block"}}}
```

While fixing the request, check the inner key. Its name must be exactly `prefix_mismatch_behavior`, and its value is either `"error"` or `"drop_block"`.

**No error, and the model lacks preserved thinking.** There the object is a no-op. The response still reports model-check drops, which are blocks removed because the current model cannot read them.